**Q: I'm about to run `claude -p` on a stranger's repo. Can I make Claude Code ignore the project's settings and MCP servers?**

Yes. Pass `--setting-sources user`, and Claude Code reads neither the project's settings files nor its `.mcp.json`:

```bash
claude -p "Summarize this codebase" --setting-sources user
```

With the SDK, the equivalent is to set `settingSources` without project settings. Make this choice before the run. `claude -p` and SDK sessions show no trust dialog, and in a never-trusted folder Claude Code would otherwise use the hooks, `env` block and helper commands such as `apiKeyHelper` from the project's settings files, and would connect `.mcp.json` servers without asking.